Public services rest on software systems, and public sector teams have to build and modernize those systems. Anthropic says that this is the work such teams can do with Claude Code, which it announced on July 7, 2026 as available in public beta inside Claude for Government Desktop, its desktop application for agencies.